**XML tag names for Claude prompts**

XML tag names, the words inside the angle brackets that label parts of a prompt, don't come from an official list. Developers on Claude Platform choose their own. Each name should say what's inside the tag, so that Claude knows what that part of the prompt is. A tag around a shop's new returns policy, for example, can be named `<new_policy>`.